**The model can't reason its way to last night's score**

Coaches using a youth football league app ask who won yesterday's under-12 match. The app, built on `claude-sonnet-5-6`, never sends match results in its requests, and the replies are unhelpful. Its developer hopes that having the model deliberate longer will fix them.

It won't. Thinking on the Claude API is the work Claude does before it answers, and it adds no facts that Claude lacks. A result the model was never given stays unknown however long it thinks, so the app has to supply the results in the request.

Thinking also does not improve every answer. A plain lookup such as a score gains little from it. The benefit shows when an answer depends on steps, as in math or analysis: for example, working out from a supplied table which teams can still reach the final.